**Which Zoom product uses the `zva:` scope prefix**

Scopes for knowledge management articles and syncs, and for reports such as engagements and transcripts, share the prefix `zva:` in Zoom's granular OAuth scheme. Examples are `zva:write:km_article` and `zva:read:list_transcripts:admin`; a `:master` form appears for none of them. The prefix belongs to Zoom Virtual Agent (ZVA), whose endpoints the Zoom plugin in anthropics/knowledge-work-plugins files under two headings, Knowledge Management and Report, in the scopes reference of its oauth skill.